**Code review: Managed Agents stream loop and webhook handler (Rust SDK, beta)**

This change adds a client for Claude Managed Agents: a loop over a session's event stream and a handler for webhook deliveries. Three comments follow.

**Comment 1: the custom tool runs inline.**

```rust
while let Some(event) = stream.try_next().await? {
    if let Event::AgentCustomToolUse(call) = event {
        let output: String = run_custom_tool(&call.name, &call.input);
        // send the result
    }
}
```

Here `Event` is an alias for `BetaManagedAgentsStreamSessionEvents`, and `run_custom_tool` is our own function. While it runs, nothing reads the stream, which limits the loop to answering a single call at a time. The same would hold for an approval prompt placed in this position.

**Comment 2: choose the right way to move it.** Our `run_custom_tool` is slow, blocking code. Please put it in `spawn_blocking`; `tokio::spawn` is the choice for slow work that doesn't block. The loop can then continue to read events while the tool works.

**Comment 3: the webhook body has been rebuilt.**

```rust
// rebuilt_body: the request parsed to JSON, then serialized again
let event = client.beta().webhooks().verify(&rebuilt_body, &headers)?;
```

`verify` must receive the raw request body, and `rebuilt_body` is not that. Change the call to use the body as received:

```rust
let event = client.beta().webhooks().verify(&body, &headers)?;
```

The earlier parsing step can go too. After checking the signature and the timestamp, `verify` hands back the parsed event.